`"tool_deferred_unavailable"` is a `stop_reason` value on the Python Agent SDK's `ResultMessage`, reported with `subtype="success"` and `is_error=True`. It means the deferred tool was no longer available when you resumed the session, for example because its MCP server wasn't connected. By default the tool call stays pending. Make the tool available and resume again without a prompt, and the call runs first. A prompt, whether passed with the resume or sent afterward, doesn't reach Claude by default. To continue without the tool, drop the call.